**Safety review of changed external plugins in CI**

When an external entry in a plugin marketplace changes, it can be put through a Claude-based policy and safety scan in continuous integration. In the anthropics/claude-plugins-community repository, that job belongs to one of three composite GitHub Actions designed to work as a system. Two of them, validate-plugins and bump-plugin-shas, handle validation and SHA maintenance. The third, their companion and the policy layer of the set, is scan-plugins, found under the path `.github/actions/scan-plugins`.